**Q: I'm getting error 2 when I subscribe to video with the Zoom Video SDK for Windows. That means I passed a bad window handle, right?**

The Zoom plugin's `video-sdk/windows` skill, in the anthropics/knowledge-work-plugins repository, gives a different cause: timing. According to the skill, a video subscribe call returns error 2 when the app subscribes too early. Its fix is to make the subscription inside the `onUserVideoStatusChanged` callback. With the Canvas API, where the SDK renders the video for you, the subscribe call looks like this:

```cpp
user1->GetVideoCanvas()->subscribeWithView(user1Window, ...);
```

Move that call into `onUserVideoStatusChanged` before you start suspecting the window handle. The skill covers this in `examples/video-rendering.md`.